The agent panel in Claude Code is where teammates appear when an agent team runs in in-process mode. It sits below the prompt input. The up and down arrow keys select a teammate, and pressing Enter opens that teammate for viewing. Teammates are the independent Claude Code instances that a lead session coordinates. Agent teams are experimental and disabled by default.